The Content Mapping Reference in the pitch-deck skill of Anthropic's Pitch Agent plugin (repository anthropics/financial-services) names three kinds of gap between source data and a pitch deck template, each with a fix to apply before populating. Missing data, which the template requires but the sources lack, is flagged for the user or sought in additional sources. Extra data with no home in the template prompts a confirmation of whether to exclude it or adjust the template. Format mismatches are handled by transforming the data to the required format.